Turning a Python `mcp.types.Tool` into something a Claude Managed Agents (beta) agent can declare takes a four-key dictionary. The tool's name stands in when its description is missing, and `cast` passes the schema to the typed parameter without altering it.

```python
{
    "type": "custom",
    "name": tool.name,
    "description": tool.description or tool.name,
    "input_schema": cast(Any, tool.inputSchema),
}
```

Here `cast` and `Any` come from `typing`. No `permission_policy` appears in this mapping, so each tool needs one added; the custom tool default is `always_allow`. The dictionary's type is `BetaManagedAgentsCustomToolParams` from `anthropic.types.beta`.